# Code review: exception order around `query()` in the Claude Agent SDK for Python

**Submitted code**

```python
try:
    async for message in query(prompt="Hello"):
        pass
except ProcessError as e:
    print(f"Process failed with exit code: {e.exit_code}")
except ResultError as e:
    print(e.result or e.errors)
```

**Comment 1: the second handler is unreachable.** `ResultError` is a subclass of `ProcessError`, and Python uses the first matching `except` clause. Move `ResultError` above its parent class.

**Comment 2: useful detail is lost.** The SDK raises `ResultError` when the Claude Code CLI has reported a terminal error result and exited. Structured fields sit on the exception: `subtype`, `terminal_reason`, `api_error_status`, `result` and `errors`. The same error result is also yielded as the final `ResultMessage`, so the loop body sees it too.

**Comment 3: other failures aren't handled.** The `claude_agent_sdk` package exports six error classes. `ClaudeSDKError` is the base error. `CLINotFoundError` means that Claude Code is not installed, `CLIConnectionError` covers connection issues, and `CLIJSONDecodeError` covers JSON parsing issues. `ProcessError` means that the process failed and exposes `e.exit_code`, while `ResultError` means that the run ended with an error result.

**Suggested revision.** The standard pattern catches `CLINotFoundError`, `ResultError`, `ProcessError` and `CLIJSONDecodeError`, in that order:

```python
from claude_agent_sdk import (
    query,
    CLINotFoundError,
    ProcessError,
    ResultError,
    CLIJSONDecodeError,
)

try:
    async for message in query(prompt="Hello"):
        pass
except CLINotFoundError:
    print("Please install Claude Code")
except ResultError as e:
    print(f"Run failed: {e.subtype=} {e.terminal_reason=} {e.api_error_status=}")
    print(e.result or e.errors)
except ProcessError as e:
    print(f"Process failed with exit code: {e.exit_code}")
except CLIJSONDecodeError as e:
    print(f"Failed to parse response: {e}")
```

With this ordering, runs that end in an error result print their structured fields, and other process failures print an exit code.